A platform engineer maintains serverless functions and Terraform files on Amazon's cloud and asks which connection would help Claude Code with that infrastructure. The answer from the claude-automation-recommender skill in the Claude Code Setup plugin is AWS MCP, an MCP (Model Context Protocol) server that the skill describes as best for AWS infrastructure management. MCP servers extend Claude by connecting it to external tools and services.

The skill recommends AWS MCP on four signals: the AWS SDK in dependencies, seen as `@aws-sdk/*` packages; infrastructure as code with Terraform, CDK or SAM; Lambda development for serverless functions; and S3 or DynamoDB usage as cloud data services. The engineer's Lambda functions and Terraform files match two of them. The skill is read-only, so it makes the recommendation without modifying files.